A solo app developer on Claude Max 20x has enabled usage credits on her account. Before she launches a new TypeScript agent, she wonders whether she needs to switch them off so that the agent spends her included monthly allowance before anything else is charged.

No switch is needed for that ordering. Her agent is built on the Claude Agent SDK, and Agent SDK usage on a Claude plan draws from the monthly Agent SDK credit before any other source. This credit is available to eligible Pro, Max, Team, and Enterprise users starting June 15, 2026, and she claims it once through her Claude account. On Max 20x, her $200 credit drains first. Only after it runs out does additional Agent SDK usage move to her enabled usage credits, at standard API rates.